**Chat message and job result arrive together: which comes first?**

*Our users keep chatting after Claude ends its turn, even while a report is still generating. Sometimes the report is done by then, sometimes it isn't.*

For async tools on the Claude Messages API, it depends on whether a result is ready. If none is, send the user's message as usual, and the call stays running. If one is, put it before the user's text in the same message:

```json
{
  "role": "user",
  "content": [
    {"type": "tool_result", "tool_use_id": "toolu_02", "content": "Job 19 finished. Report saved."},
    {"type": "text", "text": "Can you summarize it?"}
  ]
}
```

Claude Haiku 5.5 is the exception. On that model, send the ready result in a request of its own, then send the user's text after Claude's response.